Shopify, L'Oréal, and Lotte Homeshopping are the companies that Anthropic names as examples of retail leaders it has worked alongside. Anthropic says it developed a structured approach to AI transformation in retail while working with leaders like these. That approach, which runs from laying a foundation through pilots to scaling, is presented in "The enterprise AI transformation guide for retail."